The Sentry autofix quickstart (`managed-agents/sentry-autofix`) has a known limitation: it can't read issues from a Sentry organization that rejects user-bound OAuth tokens. Organizations with enforced SSO or similar identity policies can reject such tokens, and signing in again does not help. The problem is not visible at sign-in, since consent completes and the credential saves. It surfaces later as one of three symptoms: an `invalid` status from the probe that `sentry-login` runs, `mcp_authentication_failed_error` on the session, or a 403 from Sentry inside the MCP tool results.